An open-source maintainer has a large feature branch of his own and a contributor's pull request waiting on GitHub. No co-maintainer is free this week, and he wants a thorough look at both.

Claude Code 2.1.111 added `/ultrareview`, a command that runs a comprehensive code review in the cloud. It uses parallel multi-agent analysis and critique. The argument decides what gets reviewed:

```
/ultrareview
/ultrareview <PR#>
```

The first form has no arguments and reviews the current branch, which covers his feature work while it is checked out. The second form takes a pull request number in place of `<PR#>`, fetches that specific GitHub PR, and reviews it. He would use that one for the contributor's change.